A logistics firm wants Claude usable only during working hours, and a developer has been enforcing this with a reminder posted in the team chat. He needs something that gives a yes or no at the moment each person sends a prompt or attaches a document.

Inference hooks, available to Claude Enterprise organizations, allow or deny each governed request and each covered file in real time. A governed request is an inference request behind a user's conversation or session. A covered file is one that falls under file checks, a beta feature limited to some uploads on claude.ai.

His AI security server, the HTTPS service that Anthropic calls, receives a `prompt` event before inference starts. With **Check files** on, it receives a `file` event before the file is stored. Verdicts are allow or deny only; rewriting or redacting a prompt is not supported.